Agent Skills, which package instructions, metadata and optional resources for Claude, work with thirteen models from the Opus, Sonnet and Haiku families.

- Opus: `claude-opus-5-6`, `claude-opus-5-5`, `claude-opus-5`, `claude-opus-4-8`, `claude-opus-4-7`, `claude-opus-4-6`, `claude-opus-4-5-20251101`
- Sonnet: `claude-sonnet-5-6`, `claude-sonnet-5-5`, `claude-sonnet-5`, `claude-sonnet-4-6`
- Haiku: `claude-haiku-5-5`, `claude-haiku-4-5-20251001`

That makes seven Opus models, four Sonnet models and two Haiku models. Several Fable and Mythos models are supported in addition to these.